rill-explore and rill-canvas are the two dashboard skills in the Rill plugin, which is listed in the Claude marketplace for the Rill business intelligence platform. The rill-explore skill covers interactive explore dashboards. The rill-canvas skill covers free-form canvas dashboards, which can hold charts, KPIs (key performance indicators) and custom Vega-Lite visualizations.